`poll_status` is the part of a Claude API federation issuer that reports the live state of Anthropic's JWKS polling, the fetching of the issuer's signing keys. In the example response of the beta Create Federation Issuer endpoint it has one number and two timestamps:

```json
{
  "poll_status": {
    "consecutive_failures": 0,
    "last_fetched_at": "2019-12-27T18:11:19.117Z",
    "next_poll_at": "2019-12-27T18:11:19.117Z"
  }
}
```

It is typically null for inline-key issuers, which are not polled, and also when the status is temporarily unavailable or polling has not started yet.